**`getPrivilege()` on the Zoom webinar chat client**

`getPrivilege()` returns the chat privilege in a Zoom webinar, where chat permissions differ. It is called on the chat client obtained from `client.getChatClient()` in the Zoom Meeting SDK. The Meeting SDK webinars reference in the partner-built Zoom plugin (anthropics/knowledge-work-plugins) lists four values: 1 means no one, 2 means host and panelists only, 3 means everyone publicly, and 4 means everyone publicly and privately.

```javascript
const chatClient = client.getChatClient();
const privilege = chatClient.getPrivilege();
```